**Is there anything for Claude that helps with circuit board design?**

Yes. EasyGerber is a plugin listed in the Claude marketplace, at claude.com/marketplace/plugins/easygerber. Its listing summarizes it in one line: "AI PCB design, layout, and routing". PCB stands for printed circuit board, so the plugin is aimed at designing a board, laying it out, and routing it. The marketplace page for EasyGerber carries an "Add to Claude" button, which is how the plugin can be added to Claude.